"Delete widget" permanently deletes a Claude-made home screen widget in Claude for Android (beta on the Pro, Max, and Ultra plans). Open the widget's page, tap the menu at the top, then tap "Delete widget." The action also deletes the widget's artifact and its copies on your other devices. It usually deletes the scheduled task as well, with the past runs and their chats. It can't be undone.